**Calling Get Session with curl on the Claude API**

The beta Get Session endpoint retrieves a Managed Agents session from `api.anthropic.com`. In curl, the session ID comes from the `$SESSION_ID` variable, and the API key in `$ANTHROPIC_API_KEY` is sent as a Bearer token in the `Authorization` header. Two more headers set the API version and the Managed Agents beta.

```bash
curl https://api.anthropic.com/v1/sessions/$SESSION_ID \
    -H 'anthropic-version: 2026-10-21' \
    -H 'anthropic-beta: managed-agents-2026-04-01' \
    -H "Authorization: Bearer $ANTHROPIC_API_KEY"
```